**Worked example: trimming search results that code already processed**

An application on the Claude API's beta Messages endpoint (`POST /v1/messages`) uses web search results inside code execution calls. The developer wants the computed answer and has no use for the raw search blocks in the response.

**Pick the version.** Web search has three `type` values under the single name `"web_search"`: `web_search_20250305`, `web_search_20260209` and `web_search_20260318`. The last one fits, because its optional fields include `response_inclusion`, alongside `allowed_callers`, `allowed_domains`, `blocked_domains`, `cache_control`, `defer_loading`, `max_uses`, `strict` and `user_location`.

**Write the definition.**

```json
{
  "type": "web_search_20260318",
  "name": "web_search",
  "allowed_callers": ["direct", "code_execution_20260521"],
  "response_inclusion": "excluded",
  "max_uses": 5
}
```

The optional `allowed_callers` array draws on four values: `"direct"`, `"code_execution_20250825"`, `"code_execution_20260120"` and `"code_execution_20260521"`. This definition lists two.

**Predict the response.** The `response_inclusion` setting applies when a completed `code_execution` call in the same turn consumed the search result. Three cases follow:

1. A code execution call consumes the result and finishes within the turn. With `"excluded"`, the nested `server_tool_use` block and its result block are both dropped entirely.
2. The search is a direct call. The result comes back in full despite `"excluded"`.
3. The code execution call pauses before completing. The result again comes back in full.

Cases 2 and 3 stay complete so that the blocks can be sent back on the next turn, which means the client must still handle full search results. Leaving the field out gives the default, `"full"`, and case 1 would then return the complete content as well.